`external_user_details` and `metadata` are two optional objects in the body of `POST /v1/user_profiles`, the Claude API call that creates a user profile for one end customer of a developer's product. They carry whatever extra details the developer decides to send. A fuller request looks like this:

```json
{
  "external_user_details": {
    "entity_type": "individual",
    "country": "ES",
    "reference_id": "user-4821",
    "onboarded_at": "2026-03-15T10:00:00Z",
    "account_status": "active",
    "email_hash": "8fac453d04351152e705c17d1ce2a0f079400e2a0edf662e97d803427fd608c9"
  },
  "metadata": {
    "plan": "pro"
  }
}
```